The self-hosted Agent Proxy for Claude Code (public beta) guards saved credentials on github.com's REST API by refusing known requests of three kinds: those that get a token or secret, those that delete a repository or organization, and those that grant lasting access. Adding a key, adding a person, and transferring a repository are examples of granting lasting access. On other hosts, rely on your own rules and on the token's own permissions to limit what the credential can do.